**Q: Hooks and local MCP servers in Claude Desktop (Gov): sandboxed or not?**

Not sandboxed. In Claude Desktop on Claude for Government, hook commands and local MCP servers are launched as ordinary programs under the user's own account. There are two sandboxes you might expect to contain them, and neither does. One is the sandbox virtual machine, the dedicated local VM where shell commands and model-written code run for Cowork and for file analysis in Chat. The other is the Code session sandbox. Assess a hook or local MCP server as software running on the workstation under the user's account.